**Claude posts a retirement notice instead of doing the task**

Someone mentions `@Claude` in a Slack channel, the request goes undone, and the reply begins ":warning: The legacy Claude in Slack bot is retired effective October 5, 2026 and no longer responds in channels." Pairing isn't the problem here, because this notice appears in workspaces already paired with a Claude organization. The cause lies in the Claude Tag admin settings, where the channel's or workspace's **Claude Tag version** is **Legacy (disabled)**.